**When RTMS signaling counts as connected**

An opened WebSocket is not treated as a working signaling connection in the Zoom plugin's Real-Time Media Streams (RTMS) bot example, found in anthropics/knowledge-work-plugins. The bot waits for an incoming JSON message and looks at its `status`. A value of `'success'` resolves the promise with the socket. Every other value closes the socket and produces a rejection built as `Handshake failed: ${msg.error}`. The message that carries this verdict is recognized by its type, tested with `msg.type === 'handshake_response'`.